Showing another participant's shared screen in a Zoom Video SDK for Web app depends on knowing when a share becomes active. If the event payload's `state` equals `'Active'`, the app draws the share with `stream.startShareView(canvas, payload.userId)`; otherwise it calls `stream.stopShareView()`. Sending is separate and uses `stream.startShareScreen(canvas)` and `stream.stopShareScreen()`, where `stream` comes from `client.getMediaStream()`. The event that the Zoom plugin's video-sdk/web skill uses on the viewing side is `active-share-change`.

```javascript
client.on('active-share-change', async (payload) => {
  if (payload.state === 'Active') {
    await stream.startShareView(canvas, payload.userId);
  } else {
    await stream.stopShareView();
  }
});
```